**`/bin/bash`, `curl` and `jq` in the spawn-script example**

`/bin/bash`, `curl` and `jq` each have their own place in Anthropic's spawn-script example for self-hosted Claude Managed Agents (beta) sandboxes. `/bin/bash` must be provided by the base image of the sandbox. `curl` serves one purpose in the image build, which is downloading the `ant` CLI. `jq` is needed on the poller host, the machine that claims work and runs the script, where this line uses it:

```bash
ANTHROPIC_WORK_SECRET="$(jq -r '.secret // empty')"
```